A Ruby application working with Claude Managed Agents may need to see which environments exist, or to load one whose ID it has already stored. An environment is what a session names in `environment_id`, and its ID begins with `env_`. For the overview, the Ruby SDK offers `client.beta.environments.list`. For a single known ID, the method is `client.beta.environments.retrieve`.

```ruby
all_envs = client.beta.environments.list
one_env = client.beta.environments.retrieve(environment.id)
```